# Questions and answers: Claude Code credentials under Enterprise Admin Console management

**Where does Claude Code in the terminal keep the sign-in to my organization?**
It goes in Claude Code's credential store, along with any sign-in to your gateway or Amazon Bedrock proxy. Linux uses `.credentials.json` in the configuration directory. Windows uses that file or Windows Credential Manager. macOS uses the Keychain and falls back to the file if the Keychain refuses the write.

**Does `~/.claude.json` contain secrets from the connection?**
Its record of where the connection sent requests has no credentials, but it has identifying details, starting with the organization's ID. A cloud provider adds the provider, region, project, resource, base URL host, AWS profile, and Amazon Bedrock inference profiles, which can include an AWS account ID. A gateway adds its host. The identity provider's address appears with in-app Workforce Identity sign-in, or when developers reach a gateway or Amazon Bedrock proxy through the identity provider. In-app Entra ID sign-in adds Microsoft's sign-in address with the tenant ID.

**What does `claude auth logout` do to an in-app Google, Workforce Identity, or Entra ID sign-in?**
It deletes the sign-in from the computer. Only the Google sign-in is also revoked, at Google. A refresh token from an identity provider or Microsoft is not revoked by the command; stop it by revoking the developer's sessions at the identity provider or in Microsoft Entra ID.

**What if a developer switches accounts?**
When `claude auth login` signs in another Claude account or another organization, Claude Code deletes the in-app sign-in without revoking it. The same happens when the organization sign-in ends.

**Does signing in again erase it?**
The in-app sign-in stays when the same Claude account signs in to the same organization again.